Three months later, an invented cost allocation cannot be told apart from a real one, which matters when an owner is trying to work out why a job lost money. A flagged single coding gets fixed, while a tidy fake split never does. That is the argument the ap-processor skill in Anthropic's Small Business plugin makes for having Claude assign a cost with an unknown split entirely to the likeliest job, mark it unsplit, and ask the owner, in place of dividing it evenly.